**Giving Claude Code a reusable workflow**

To hand Claude a workflow, a body of knowledge, or a set of instructions that it can pull in by itself when relevant, write the material into a `SKILL.md` file. Typing `/skill-name` triggers it yourself. The format is the Agent Skills open standard, to which Claude Code adds subagent execution and invocation control. A file like this is called a skill.